**Q: Claude in our Slack just answers "Claude Tag has been turned off for your Claude organization (the one this Slack workspace is connected to). A Claude admin for that organization can turn it back on in Claude admin settings." What does that actually mean?**

That reply has two possible causes. Either the **Enable Claude Tag in Slack** switch is off in your Claude organization's admin settings, or the organization isn't enabled for Claude Tag, which is the product that answers `@Claude` mentions in Slack. An Owner can check the switch at `claude.ai/admin-settings/claude-tag`. The wording suggests that an admin can always reverse it, but a compliance configuration on the organization can lock the switch so that even an Owner can't turn it on.